# The Claude Fable 5.2 launch offers: an overview

Claude Fable 5.2 launches on November 9, 2026, and Anthropic marks the occasion by giving subscribers on eligible paid Claude plans extra Fable usage for a limited time. There are two offers. Both begin at launch, and both apply to the whole Fable family: Fable 5.2, Fable 5.1, and Fable 5.

**A week of included Fable models.** Pro plans and standard seats on Team plans normally run Fable models on usage credits. From November 9, 2026 through November 16, 2026 at 11:59 pm PT, Fable models are part of these plans' weekly usage limits, and up to 50% of those limits can go to Fable at no extra cost. Beyond that 50%, or after the week closes, Fable usage is billed to usage credits if the subscriber has turned them on.

**Resets scaled to tenure.** Max plans, Ultra plans, premium seats on Team plans, and premium seats on legacy seat-based Enterprise plans already include Fable models. They receive Fable limit resets, which restore usage already spent. A paid subscription of less than six months earns one reset, six to 12 months earns two, and more than 12 months earns three. Resets require paid billing in place before November 9, 2026 at 10:00 am PT.

Several plans are outside both offers: the Free plan, standard seats on legacy seat-based Enterprise plans, self-serve Enterprise plans, and usage-based Enterprise plans. HIPAA-ready Enterprise plans can't use Fable limit resets.